The Anthropic SDK gained types for async tools that an older installed version may lack, so applications using the feature should run the latest version. Async tools on the Claude Messages API (Claude Opus 4.8 and newer) let an application mark a slow custom tool call as running and send its result later. Two shapes are involved: the `status` field on a `tool_result` block and the wait tool entry in `tools`.

```json
{ "type": "wait_20261101", "name": "wait", "max_wait_seconds": 600 }
```